**Per-case wall-clock ceiling**

A per-case wall-clock ceiling is a hard limit on the total time that one test case may take in an eval harness for the Claude API. It works independently of stream liveness, meaning it fires whether or not the streaming connection still shows activity. The independence matters because a hung stream can emit keepalives indefinitely, which defeats timers that wait for inactivity. Only a limit on total case time reclaims the worker slot that the stuck case occupies.